**Which computer use version should a rejected request send?**

The answer depends on the model and platform. An earlier tool version works if one is listed for that combination, though there may be none. For a Claude model that supports the computer use toolset, the type to send is `computer_toolset_20260801`, in place of `computer_20250124` or `computer_20251124`, followed by the remaining migration changes. Either choice addresses the Claude API's 400 error saying that the model `does not support tool types`.